**Kowalah: a marketing plugin in the Claude marketplace**

Kowalah is a plugin listed in the Claude marketplace on claude.com. Its intended users are marketing team leaders who are rebuilding how their team works.

The marketplace listing describes two ways into the plugin. The first is about process. A leader starts from a reference process for their function, meaning a model of how that function's work can be run. The reference process comes with KPIs (key performance indicators, the measures a team tracks) and with sourced benchmarks, and its stated purpose is to let the leader "see what good looks like."

The second way in is about a specific piece of work. The user tells Kowalah which project they are on, and, according to the listing, it drafts the plan, brief or reply. The listing offers three sample projects: a campaign, an event, and leads going cold.

One further benefit depends on having an account. With a Kowalah account, the listing says, the team's context, processes and goals sit in one place, so that everyone works from the same playbook.

The plugin contains a connector and a set of skills. The connector is itself called Kowalah and connects to mcp.kowalah.com. The skills, each named for an area of marketing work, include:

- buyer-enablement-tools
- campaign-planning
- churn-reduction
- content-production
- customer-advocacy
- customer-interviews